Before a meeting UUID goes into the URL for Zoom's meeting summary request, check its first character. If it is a slash, a single encoding pass is not enough, and the JavaScript should read:

```javascript
encodeURIComponent(encodeURIComponent(meetingUUID))
```

UUIDs that begin with anything else get one `encodeURIComponent(meetingUUID)` call in the sample function `getMeetingSummary`. The partner-built Zoom plugin for Claude states this double-encoding rule in its AI Companion Integration guide.